**Q: How do I split Claude Code plugins by origin in telemetry, like official versus our company's versus somebody's local one?**

Group on the `plugin.scope` attribute of the `claude_code.plugin_loaded` event. Claude Code sends this OpenTelemetry event once per enabled plugin at session start, and `plugin.scope` holds the plugin's provenance category, meaning where the plugin comes from. It takes one of five values: `"official"`, `"community"`, `"org"`, `"user-local"`, or `"default-bundle"`. Keep it separate from `enabled_via` on the same event, which describes how the plugin was turned on. A breakdown by `plugin.scope` gives you the origin split you're after, counted per plugin load.